Four labels are available for a required message ordering: spec-verified, spec-recalled, code-reconstructed and unconstrained. Each ordering gets one, together with the spec section, remembered quote or intent source it rests on. Alongside these go file:line locations for the authentication boundary, where a peer's identity is established, and for the implemented state machine. All of this is needed to satisfy the "Done when" checklist of the Claude Security plugin's Early Reachability Audit.